**How to measure a binder's hydrophobic surface in Binder Gauntlet**

These steps follow the developability reference of Binder Gauntlet, Anthropic's skill for designing and checking de novo miniprotein binders. The checks need only open tools (python, biopython, DSSP, and freesasa or biotite/prody), the sequence, and a designed or re-predicted complex model. They finish in seconds per design on a CPU.

1. **Isolate the binder.** Delete the target from the complex model and compute per-atom SASA (solvent-accessible surface area) with freesasa on the binder alone.

2. **Find hydrophobic patches.** A patch is a connected set of exposed side-chain atoms lying within about 5 Å, drawn from A, V, I, L, M, F, W, Y and P, plus C if present. Report the area of the largest patch and the total exposed hydrophobic area.

3. **Compute a SAP-like score per residue**, after Chennamsetty et al. 2009. For the atoms inside a 5 Å (or 10 Å) sphere, multiply (atom SASA / max side-chain SASA of that residue type) by residue hydrophobicity on the Black & Mould scale, where Gly = 0, and sum the products.

4. **Report the SAP results.** Give the maximum per-residue SAP and list the free-surface residues with SAP > 0, which marks a net-hydrophobic exposed neighbourhood. Compare their count with the same number for the positive control or reference proteins, not with a fixed cut-off.

5. **Split by face.** Run both the patch and SAP calculations twice: once for interface residues (within 4–5 Å of the target in the complex) and once for the non-interface surface. The interface is allowed to be hydrophobic, whereas a large hydrophobic patch on the free surface is the aggregation and non-specificity flag.

6. **Add the interface hydrophobic fraction.** The reference notes that BindCraft keeps binder surface hydrophobicity below 35%.